A hobbyist named Ingrid hand-wrote a tiny HTTP client, and two of its requests bounce with different errors, one 400 and one 421. Both come from srt-proxy, the standalone proxy of Anthropic's Sandbox Runtime, and the `X-Deny-Reason` header tells them apart. The 400 carries `bad_request`. It covers a request that the decider (the separate process that approves traffic) cannot be asked about, a malformed request target, an HTTP/1.1 request without Host, or a request head past 2 MiB. The 421 carries `misdirected`. It means that the Host header, the TLS server name or an absolute-form authority (the host in a full-URL request line) does not name the target, or that the server name could not be read. Ingrid should check for a missing Host header in the first case and for mismatched names in the second.